A yoga studio manager has just approved her month of posts and expects designs to start immediately. Instead Claude begins asking about photos and headlines, and she wonders why.

The canva-creator skill in Anthropic's small-business plugin prescribes a fixed order to avoid empty placeholders. Canva autofill, which fills a template's fields, leaves blanks without warning when a value is missing. Firing every `POST /autofills` call in parallel right after the calendar is built can leave half the designs with empty image slots because product photos weren't uploaded first.

The skill's order is:

1. Build the calendar.
2. Inventory every autofill field slot by slot.
3. Upload missing product images.
4. Confirm all field values with the owner.
5. Generate the designs in parallel, with every field pre-populated.